**Code review: a script that saves a group's Claude Code managed settings**

A teammate at a Claude Enterprise organization submitted this shell script. It calls the Claude API's Get RBAC Group Claude Code Managed Settings endpoint, in the beta Claude Code Managed Settings API, and a later step loops over the keys of the returned `settings` field.

```bash
curl https://api.anthropic.com/v1/organizations/claude_code/managed_settings/rbac_groups/$RBAC_GROUP_ID \
    -H 'anthropic-version: 2026-10-21' \
    -H "Authorization: Bearer $ANTHROPIC_API_KEY" > group.json
```

**Comment 1 (blocking): the required header is absent.** The script sends the header that this endpoint treats as optional, `anthropic-version`, and omits the mandatory one. Without `anthropic-beta: ce-claude-code-managed-settings-2026-10-06` the API answers `404`. An organization that has not been enabled for the beta sees the same status, so a `404` that persists after the fix may point there.

Suggested version, run with an organization-level Admin API key scoped to `read:claude_code_managed_settings`:

```bash
curl https://api.anthropic.com/v1/organizations/claude_code/managed_settings/rbac_groups/$RBAC_GROUP_ID \
    -H 'anthropic-version: 2026-10-21' \
    -H 'anthropic-beta: ce-claude-code-managed-settings-2026-10-06' \
    -H "Authorization: Bearer $ANTHROPIC_API_KEY" > group.json
```

**Comment 2 (blocking): the loop assumes that `settings` is always a map.** In the `BetaClaudeCodeRBACGroupManagedSettings` response, `settings` is the group's settings document, but it comes back as `null` once that document can no longer be read. The loop needs a check for that case. Please do not record `null` as an empty document. Print a message saying that the document is unreadable and that replacing it resolves the problem.

**Comment 3 (no change needed):** keeping `anthropic-version: 2026-10-21` is fine.